**Q: I assumed that whatever my Claude Code mod's slash command prints is only for me. Claude doesn't see it, right? Also, can a command print nothing?**

Claude does see it by default. The `text` your `command.run` hook returns prints in the transcript after the plugin's name, and Claude reads it unless you hide it. Hiding takes `{ text, isTextDisplayOnly: true }` returned from a hook that doesn't call `next`, with no `immediate` on the registration, on Claude Code v2.1.326 or later.

For no output at all, return an empty object. That suits a command whose only job is to open a pane.

```javascript
// Prints in the transcript, and Claude reads it
on('command.run', { command: 'standup' }, async ($, e) => {
  return { text: 'Summary for the last 1 day(s): ...' }
})

// Prints nothing
on('command.run', { command: 'board' }, async ($, e) => {
  return {}
})
```